A staff engineer has confirmed that no files in his project import each other in a circle, and he assumes that the port order is settled. The Claude Code Migration Kit's README gives a reason to check further: Bun's port had a clean file graph and still hit about 16K compile errors from package-level cycles that nobody had checked.

The kit's dependency map, one of the artifacts of Step 1, covers both levels. It is built with `scripts/depmap_*.py|.mjs` and `prompts/01`, and it is a deterministic script, not agent judgment. The map orders the work and finds the cycles at file granularity and also at the target language's package granularity. His own check covered only the first of the two.